One Python function can serve both plain Claude API requests and requests with a system prompt, the string of guidance on how Claude should respond. The caller decides which kind to send by supplying or omitting a keyword argument:

```python
answer = chat(messages)
answer = chat(messages, system=system)
```

The first line uses no system prompt, and the second passes the string held in `system`. Both calls work because the developer-written helper has the signature `chat(messages, system=None)` and forwards `system` to the API only when it is provided.